**Design note: where an mcpdo load run executes**

The MCP Inspector's mcpdo client keeps connections open in a daemon, and `mcpdo tools/call --load` runs the load test inside that daemon. Several behaviours follow from that placement.

The run uses the connection's live client, with its transport, headers and OAuth tokens. The `mcpdo` process makes one round trip for the whole run, so a long `--load-duration` or a long staircase of load stages is not cut off. Each individual call remains subject to the connection's request timeout. Since a connection runs one call at a time and the run is that call, later commands on it wait. Other connections and already running `logging/tail` or `resources/subscribe` streams are unaffected.

File reading stays with the caller. `mcpdo` resolves `--load-scenario`, `--load-args-file` and `--load-baseline` paths against your working directory and sends the parsed contents to the daemon.

Extra sessions are the daemon's job. `--load-connections`, `--load-churn` and `--load-subscribers` build them from the connection's stored settings with stored credentials only, so connect before starting. The connection's own client is always the first session. The extras are absent from `connections/list` and close when the run ends. If a running `resources/subscribe` stream already subscribes the connection to the `--load-subscribe` resource, the run listens on it and leaves it subscribed afterwards.

All Inspector load flags are accepted except `--output` and `--load-workers`. The default `--format text` prints the CLI's summary table, with progress lines on stderr. `--format json` prints the bare summary object, without the `{ "result": … }` envelope, and requests no progress lines. A breached threshold or baseline exits `10` once the summary is printed, with the envelope `code` that the CLI uses.